While adding a form to a Claude Code mod, a QA engineer sees a message saying `needs a key`. Some of her controls have an identifier and some don't, and she wants to know which ones must.

Every `Input` (text field) and every `Select` (dropdown) in a mod needs a `key` prop, for example `key: 'size'`. A `Button` may skip it if it has a `label` prop or a single string child. In that case the label or the string serves as its key.

```javascript
Input({ key: 'new-note', label: 'Note', value: '', onSubmit: addNote })
Button({ label: 'Add one', onPress: addOne })
```

The field's key is `new-note`, and the button's key is `Add one`. The callbacks `addNote` and `addOne` are her own functions. Keys matter for her test suite too, because a test presses or types into a control by its key.